"Deploy main to staging." is ready to go out, but it isn't the first call that the program makes. A Python client for Claude Managed Agents (beta) begins listening before it speaks: it enters a `with` block on `client.beta.sessions.events.stream(session_id)`, and only from within that block does it post the `user.message` event with `client.beta.sessions.events.send`. After sending, it iterates over the stream object to read the session's events as they arrive.